**Claude: semantic understanding plus speed in content moderation**

Claude combines two qualities that content moderation often needs together: semantic understanding (grasping what a piece of content means) and the ability to deliver decisions quickly. The older approaches each fall short on one of these. Traditional machine learning techniques, such as bag-of-words models or simple pattern matching, often have difficulty capturing tone, intent and context. Human moderation systems excel at interpreting meaning but require time for the content to be reviewed.